# Briefing: zeros, blanks and totals that mislead

**Subject:** the inventory-planner skill in Anthropic's Small Business plugin

The skill works with two measures. Velocity is how fast an item sells, and it needs units sold by date. Days of cover is how long the stock will last, and it needs stock on hand. Both depend on a SKU or item ID, without which the skill cannot proceed for that item. An item that lacks dated sales gets no velocity and no stockout date and is flagged. An item that lacks a stock figure is flagged too, because velocity alone cannot say when it runs out.

Figures that are present can still give the wrong picture, and the skill names several cases.

**A zero in Square stock.** With Square, sales come from transactions and stock comes from the item catalog inventory counts. Inventory tracking there is often only partially enabled, so Claude is told to check which items actually have counts before accepting a zero as a real zero.

**A run of zero sales.** When a stretch with no sales coincides with zero stock, the skill reads it as a stockout and not as demand. The reference file `velocity_and_reorder.md` takes the subject further.

**A total across Shopify locations.** Summing stock is right only when the owner sells from one pool. Otherwise each location has its own stockouts, which the total conceals.

**A product-level sales rate.** Velocity is measured per variant. A shirt that sells fine in medium and never in XL appears healthy if only the product as a whole is examined.